The Terraform block for a car-wash membership app's promotions channel has no `enabled` line at all, so its developer assumes Claude is off there and expects the channel's removal to go through. The workspace, however, turns Claude on in every channel that doesn't set its own value.

That inherited value matters. The Claude Tag API, a beta for Claude Enterprise organizations only, usually refuses to remove a Slack channel while Claude is on, whether the channel switched Claude on itself or inherited that state. The fix is to write `enabled = false` in the `settings` of the `anthropic_beta_claude_tag_slack_channel` resource, set `deletion_protection = false` outside `settings`, and run `terraform apply` before destroying anything.

One exception applies: with a restricted compliance configuration, removal succeeds while Claude is on, and `enabled` should be left alone. Removal can't be undone in either case.